A care coordinator at a rehabilitation center likes to keep each program's work with Claude grouped in its own space. Her employer's Claude Enterprise organization has HIPAA compliance activated and has accepted Anthropic's Business Associate Agreement (BAA). She notices a similarly named space in another Claude product and considers moving her work there.

The feature she wants is Projects, and the place where she uses it decides its status. In Claude Enterprise, only projects in chat are eligible under the BAA. Projects in other products are not covered, and that stays true even when the organization makes them accessible to members. Being able to open one says nothing about coverage. For work that has to remain under the BAA, she should create and keep her projects in chat.